A sports analytics site stops reading events as soon as Claude's match report receives its first grade, then publishes. Some published reports turn out to be early drafts.

The report runs in Claude Managed Agents (beta) as an outcome, where a grader scores each iteration against a rubric and emits `span.outcome_evaluation_end` every time. Breaking on that event alone is the bug, because on a `needs_revision` result the session keeps running and the agent starts another iteration.

The drain loop, the loop that reads session events until it is time to stop, should keep the usual idle-break gate. Here it is in TypeScript, evaluated for each event:

```typescript
event.type === 'session.status_idle' && event.stop_reason?.type !== 'requires_action'
```

The first half waits for the session to go idle. The second half excludes the case where the session is waiting on the client.